**Q: Coming from webcam capture in the Zoom Meeting SDK, I suspect I can't count on a steady frame size or frame rate for shared screens. Correct?**

Correct. According to the Windows Meeting SDK guide in the partner-built Zoom plugin for Claude (anthropics/knowledge-work-plugins), screen share resolution can change dynamically, for example when a window is resized. The share frame rate is variable, depends on the content, and is typically lower than video. The guide describes video capture differently: it has a fixed camera resolution and a consistent frame rate of 30fps. Each share frame reports its own dimensions through `GetStreamWidth()` and `GetStreamHeight()`, and the guide's renderer delegate reads them on every frame to check for a resolution change.